The `procedure-coding` skill, in Anthropic's anthropics/healthcare repository, has Claude list every billable service performed at an encounter, and it names three kinds of item to leave off that list. The first is any service that was planned but not performed. The second is a result referenced from a prior date. The third is anything already bundled into a procedure's global package.